A coffee roaster's name is registered for one kind of goods, and another business has begun using a similar name on something quite different. The owner asks in-house counsel whether the letter can simply cite the registration as if it covered everything. The cease-desist skill in the ip-legal plugin (Anthropic's claude-for-legal repository) says no, under its drafting rule "No overbroad assertions."

If the mark is registered in one class and the accused use is in a different class, the skill tells Claude to say so in the cease-and-desist letter (C&D) and not to pretend that the registration covers both. The skill's stated reason is the risk to the sender: overbroad C&Ds are evidence of bad faith and can support §43(a)(1)(B) or Rule 11 exposure.